Two mistakes can corrupt an organization-wide spend report for Claude Enterprise: reading amounts as whole currency units, and reading only part of the list. Amounts arrive as decimal strings in minor units, so a USD value of `"2500"` is 2500 cents, or $25. Lists arrive in pages linked by an opaque cursor, so full coverage calls for an explicit `limit` and a pass over all pages. These conventions apply equally to the Usage and Cost Analytics API and the Spend Limits API.